**Append-only conversation history with Claude Fable 5.1**

An append-only history is one that only grows at the end. With Claude Fable 5.1 on the Claude API, this means each assistant turn goes into `messages` exactly as the API returned it, thinking blocks included, and earlier turns are not edited between requests. The practice exists because the API passes a thinking block only while everything that came before it is unchanged. In the Python SDK, appending the full `response.content` preserves the turn:

```python
# response is the result of the previous Claude API call
messages.append({"role": "assistant", "content": response.content})
```